Late in a long refactoring session, a mobile app developer realizes she has been confirming her coding assistant's requests on reflex, barely reading them. Anthropic has a name for this: "approval fatigue", where users might not pay close attention to what they're approving. It was one of the reasons Anthropic gave, on October 8, 2025, for shifting Claude Code toward sandboxing; the other was that constantly clicking "approve" slows down development. Claude Code had relied on asking permission for most operations. Sandboxing takes a different route. It creates pre-defined boundaries, and inside them Claude can work more freely instead of asking permission for each action. Anthropic said its aim was to make Claude Code both safer and more effective than the permission-by-permission method allowed.